**`BetaMessageBatch` as the return value of a batch cancellation**

`BetaMessageBatch` is the object that the Claude API's beta Cancel a Message Batch endpoint returns. Its example 200 response has ten top-level fields:

```json
{
  "id": "msgbatch_013Zva2CMHLNnXjNJJKqJ2EF",
  "archived_at": "2024-08-20T18:37:24.100435Z",
  "cancel_initiated_at": "2024-08-20T18:37:24.100435Z",
  "created_at": "2024-08-20T18:37:24.100435Z",
  "ended_at": "2024-08-20T18:37:24.100435Z",
  "expires_at": "2024-08-20T18:37:24.100435Z",
  "processing_status": "in_progress",
  "request_counts": {
    "canceled": 10,
    "errored": 30,
    "expired": 10,
    "processing": 100,
    "succeeded": 50
  },
  "results_url": "https://api.anthropic.com/v1/messages/batches/msgbatch_013Zva2CMHLNnXjNJJKqJ2EF/results",
  "type": "message_batch"
}
```

Five of those fields hold timestamps, `request_counts` is a nested object, and `type` has the value `"message_batch"`.